**Q: An outside contributor opened a PR from their fork. I assumed Claude Code Action treats that like any other pull request by default. Doesn't it?**

No, fork PRs are handled differently. Claude Code Action, the GitHub action published as `anthropics/claude-code-action@v1`, skips pull requests from forks unless the `allow_fork_prs` input is set to `true`. Its custom automations documentation gives this rule right after an example that automatically reviews PRs from specific authors or external contributors. Even if such a workflow selects your contributor by username, the action will still skip their pull request when it comes from a fork and `allow_fork_prs` has not been set to `true`.